**What does the outreach-composer skill in Anthropic's Small Business plugin actually do?**

It writes prospect outreach and follow-up sequences that sound like the business owner wrote them, not like an AI did. The skill is one of those in Anthropic's Small Business plugin, published in the anthropics/knowledge-work-plugins GitHub repository. Its job has five parts. It learns a voice profile (a record of how the owner writes) from the owner's own sent mail. It grounds every message in something specific about that prospect. It builds the follow-up sequence behind the first message. It queues every send for the owner's approval. Finally, it logs each touch, meaning each contact with the prospect, to the CRM.